**Our MCP directory listing's secret got rotated. Will the Compliance API activity feed show the new secret, or at least which header changed?**

Neither one appears. When you query `GET /v1/compliance/activities`, a change to your organization's MCP directory listing shows up as an `mcp_directory_server_updated` activity. For a credential action (a credential being set, rotated or cleared), the activity can include an optional `credential_types` array that names only the kinds of credential that changed. The possible entries are `client_id`, `client_secret`, `header` and `unspecified`. The credential values, the client IDs and the header names aren't recorded. You can therefore learn that a client secret or a header credential changed, but the activity won't tell you what it changed to or what the header was called.